**Telling the API where the fixed part ends**

Each request from Kwame's museum guide chatbot has two parts: a long, fixed description of the exhibits, then whatever the visitor asks. He wants the Claude API to reuse the fixed part and wonders how it would know where that part stops.

In prompt caching, which reuses an already-processed prefix across calls, the static prefix is declared by placing a "breakpoint" after it. An explicit breakpoint is a `cache_control` marker on a block. In the Python SDK, Kwame marks the system prompt block:

```python
r = client.messages.create(
    model=MODEL,
    max_tokens=512,
    system=[{"type": "text", "text": SYSTEM_PROMPT, "cache_control": {"type": "ephemeral"}}],
    messages=[{"role": "user", "content": question}],
)
```

Here `SYSTEM_PROMPT` holds the exhibit text and `question` comes from the visitor. Alternatively, passing `cache_control={"type": "ephemeral"}` at the top level of the request makes the API place one breakpoint after the last cacheable block. Either way, the prefix must stay unchanged to be read back.